Inline message delivery is the key pattern of the Claude Cookbook's async multi-agent orchestration recipe. After the Python agent loop has run a turn's tool calls, it drains the agent's inbox from the shared hub and appends the rendered messages to the last tool result:

```python
inbox = hub.drain(name)
if results:
    results[-1]["content"] += hub.render(inbox)
messages.append({"role": "user", "content": results})
```

Here `results` is the list of `tool_result` blocks for the turn, `hub.drain` empties the inbox, and `hub.render` formats the messages as text. Because messages arrive this way, agents never poll for them.